# Troubleshooting Decision Guide for Claude Code Action

Use this guide when Claude Code Action, the GitHub action `anthropics/claude-code-action`, does something unexpected. Match the symptom, then apply the check.

**You cannot tell what Claude did.** Open the GitHub Action log for Claude's run. It contains the full execution trace.

**Your comment did not trigger Claude.** Look at how the mention was written. The trigger uses word boundaries, so `@claude` has to stand as a complete word. `@claude-bot`, `@claude!` and `claude@mention` won't work unless you customize the `trigger_phrase`.

**A Bash command did not execute.** In auto mode, which is the default, any Bash command not covered by an allow rule goes to a safety review, and that review can block it. If the run uses `--permission-mode acceptEdits` or `default`, most Bash commands are denied unless they have been allowed.

**Comments show a username other than claude[bot].** Check the workflow file for a `github_token`. The claude[bot] name appears when the action uses its built-in authentication, and a supplied `github_token` makes the action use that token's authentication instead. Remove `github_token` unless you are using a custom GitHub App.

**Errors appear with your own executables.** When `path_to_claude_code_executable` or `path_to_bun_executable` is set, the action skips automatic installation, so confirm that the executables are available in the GitHub Actions environment. Then check versions. An older Claude Code version may cause problems if the action uses newer features, and an incompatible Bun version may cause runtime errors.